Reading who a member-owned Plugin is shared with in a Claude Enterprise organization takes a key with one of three scopes. `read:plugins` and `read:org_audit` each work on an Admin API key. `read:compliance_org_data` works on a Compliance Access Key, but only for as long as the Compliance API is enabled; when it is not enabled, that scope is not accepted. These are the credentials for `GET /v1/organizations/plugins/{plugin_id}/shares`, the Claude Plugins API call known as List Plugin Shares.